`target_search`, one of the six primary tools in the ChEMBL connector for Claude, queries biological targets in EMBL-EBI's ChEMBL database. Targets here are proteins, enzymes, and receptors, and the search can run on a name, a gene symbol, or an organism. Its results provide protein accessions, Gene Ontology annotations, and cross-references to UniProt and other databases.